**Q: For Claude's domain verification, do I overwrite our existing TXT record with the string shown in the box?**

Don't overwrite anything, and don't retype what you see in the box. When verifying a domain for Claude single sign-on (Team, Enterprise or Claude Console), add a new DNS TXT record next to the ones you already have. Get its value with the copy button, since the real string, which starts with `anthropic-domain-verification-`, is longer than the visible portion. Paste it unchanged into the record's Value field, because the value is case-sensitive. The record's domain must be exactly the one you entered during verification, subdomains included. Your DNS provider's documentation explains how to add the record.